Two different FEV1 values in one clinical note raise the question of which to extract. The answer comes first from the variable's schema `description`, which may name the wanted reading (for instance "post-bronchodilator"). Without that guidance, the most recent or most specific value is chosen, and a `flag` records the conflict along with the verbatim text of both candidates. Anthropic sets out this procedure in Step 2 of clinical-note-extract, a skill in its anthropics/healthcare repository on GitHub.